A platform that people can build lasting businesses on top of: Michael Truell said that commitment was there from the start, and that it comes from being principled. The co-founder of the AI coding platform Cursor was explaining what, apart from model quality, drew his company to its model provider. He noted that the provider's principles, well known on safety, carry over to the way it serves customers. The provider he was describing is Anthropic.